**Review: a grant handler for self-hosted Claude Managed Agents**

A team submits its design for validating workload authorization grants, the JWTs that a self-hosted Claude Managed Agents deployment signs and trades for access tokens to MCP servers. The design reads:

- Look up the agent by `sub`.
- Verify the signature and `exp` only.
- Run the agent's permission checks on its first request, then skip them.
- When `scope` is missing, issue the default scope without a check.

**Lookup by `sub`.** Replace this. The `sub` value can change, so it can't identify the agent. Use `iss` and `agent_id` together, and require that the pair names an agent on the list from the deployment's operator. A claim shared among agents is no substitute.

**Incomplete validation.** The signature check should accept `RS256`, `ES256`, `ES384`, or `ES512` under the key set trusted for `iss`. Three checks are missing: a `typ` header of `oauth-wag+jwt`, your issuer URL in `aud`, and a `jti` that is new.

**First-request-only checks.** Users of the deployment create agents and pick the MCP server, the scope, and the tenant (`aud_tenant`). Every check therefore belongs on each request, including whether this agent can use the MCP server named in `resource`.

**Unchecked default scope.** The agent must be allowed to have whatever `scope` requests. When the parameter is absent, the same test applies to your default.

**If a fix isn't possible.** A server that can't make one of these checks shouldn't accept grants, and the same holds when the authorization server or MCP server serves several tenants. The operator should raise such a case with their Anthropic account team first. Keycloak alone is excepted, through its dedicated setup.